**Still on Claude 4.x: which IDs take a schema?**

*We haven't migrated to the Claude 5 generation yet. Exact model strings, please, for 4.x models that can return JSON matching a schema I send.*

That capability is structured outputs on Claude Platform, and six Claude 4.x model IDs support it:

- Opus: `claude-opus-4-8`, `claude-opus-4-7`, `claude-opus-4-6` and `claude-opus-4-5-20251101`
- Sonnet: `claude-sonnet-4-6`
- Haiku: `claude-haiku-4-5-20251001`

Copy the strings exactly. The Opus 4.5 and Haiku 4.5 IDs in this list end with a date suffix, and the other four do not. If your services run on any of these six, you can send a JSON schema with the request and have the response follow it without moving to a 5.x model first.